Landing pages and interactive demos are no longer what the asset-building skill produces; a customer deck, a one-pager or a leave-behind drawn from account data, free of invented numbers, takes their place. Likewise, best, likely and worst scenarios have given way to a narrative organized as commit, best-case and pipeline. The first change applies to `create-an-asset` and the second to `forecast`, two skills that kept their names but changed behavior in version 2.0 of Anthropic's Sales plugin.